**We have an API key per service today. For the cutover to Claude Models on Google Cloud (Anthropic managed), do I reuse those keys or mint a fresh batch?**

Neither. Keys from your existing Anthropic organization don't carry over to the new organization, and creating new API keys isn't how you rebuild access there. For Claude Models on Google Cloud (Anthropic managed), you grant IAM roles on the Google Cloud project instead, so your task is to map each service that holds a key today to an identity with a role on that project.

Two more things stay behind along with the keys: workspaces and Claude Console settings. List the ones you depend on in the old organization, then recreate them in the new one as part of the cutover.